Live output and a token count can come from a single request in the Claude API Python SDK. The program opens a stream on the SDK client `client`, prints text while Claude generates it, and then, still inside the `with` block, fetches the complete message and reads its usage. The pieces that do this are the `text_stream` iterator, the `get_final_message()` method and the `usage.output_tokens` attribute.

```python
with client.messages.stream(
    model="claude-opus-5-6",
    max_tokens=64000,
    messages=[{"role": "user", "content": "Hello"}]
) as stream:
    for text in stream.text_stream:
        print(text, end="", flush=True)

    final_message = stream.get_final_message()
    print(f"\n\nTokens used: {final_message.usage.output_tokens}")
```